**Q: Which part of the Claude Vertex AI course teaches how to test whether my prompts actually work?**

Look at "Prompt evaluation", the second module of the Claude Academy course "Claude with Google Cloud's Vertex AI". An eval is short for an evaluation. After an opening lesson that shares the module's name, it has lessons on a typical eval workflow, generating test datasets and running the eval.

Grading gets two separate lessons, one called Model based grading and one called Code based grading, so both approaches to scoring results are covered. The module ends with the "Quiz on prompt evaluation".